Nine categories of endpoint documentation come with one plugin in the Claude plugin marketplace: authentication, couriers, labeling, tracking, smart shipping, pricing and services, webhooks, utilities, and third-party integrations. "Pricing and services" counts as a single category. The endpoints belong to the Voila API by The Despatch Company, and the plugin that documents them shares its name, Voila API.